**Choosing where to put a hook for a Claude Code subagent**

Decide first how widely the hook should apply. A check meant for one Claude Code subagent, running only during the time it is active, belongs in that subagent's frontmatter; if the subagent is project-level, accept the workspace trust dialog for its folder so the hook can run. A check that should cover the whole session, including work done inside subagents, belongs in `settings.json`.